**User profile activity types in the compliance feed**

`platform_user_profile_deleted` and `platform_user_profile_google_managed_data_controls_updated` are activity types in the Claude Compliance API's `GET /v1/compliance/activities` feed. `platform_user_profile_deleted` records that a user profile was deleted. `platform_user_profile_google_managed_data_controls_updated` records that the Google-managed data controls of a user profile were updated. Both are accepted by the `activity_types[]` filter, which cannot be used together with `exclude_activity_types[]`.